An engineering team's issue-triage bot uses server tools and MCP tools. A turn breaks off with no usable token, and the saved assistant output contains a tool call that never got an answer, along with other leftover blocks. The developer plans to nudge Claude with a new message and needs to know which pieces to keep.

Under Resumable Messages, the Claude Platform beta enabled by the header `resumption-2026-10-08`, a turn continued by a `user` message instead of a resumption token must be cleaned up first. Two removals apply:

- Delete any `server_tool_use` or `mcp_tool_use` block that lacks a result, unless the call is a skipped one.
- Delete any `connector_text` block that has neither a tool call nor a `fallback` block after it.

Preparation also includes placing a `tool_result` for each non-skipped `tool_use` block at the start of the `user` message.